Deleting a credential works, but replacing the plugins or updating the instructions of the same Claude Tag Bundle fails with `400`. That pattern in the Claude Tag API (beta, Claude Enterprise organizations only) fits a Bundle attached somewhere the API doesn't support, for instance to a project or to a whole Enterprise Grid. The API supports channels, group direct messages, workspaces, Slack defaults, and channel rules, while most other attachments are unsupported. The error code on those failed changes is `bundle_attachment_not_supported`.